Two senior designers at a small app studio are interviewing a finalist together, and last time they both asked about the same project. The worked example for the job-post-builder skill in Anthropic's Small Business plugin handles this in Stage 3 of its sample interview guide, a panel of two senior product managers.

The panel is split by competency, meaning the area that each interviewer is responsible for assessing. Panelist A owns product judgment, which is how the candidate makes tradeoffs. Panelist B owns cross-functional collaboration, which is how the candidate works with engineering and design. Questions are pre-assigned to each panelist so the candidate isn't asked the same thing twice. The example is a made-up Senior Product Manager hire, and the two designers can use its pattern by settling who owns which area and which questions before the interview.